Lena's design agency offers a Model Context Protocol (MCP) server that shows a clickable color picker inside the chat and supplies written brand guidelines. One customer works in Kiro, another in Cherry Studio, and both ask whether everything will work for them.

The picker depends on MCP Apps (`io.modelcontextprotocol/ui`), the extension for interactive HTML interfaces rendered inline in the conversation. The guidelines depend on Skills over MCP (`io.modelcontextprotocol/skills`), which lets a client discover skills and read their instructions and supporting files. According to the community-maintained MCP Extension Support Matrix, the host application Kiro has partial support for MCP Apps, and Cherry Studio has partial support for both MCP Apps and Skills over MCP. Lena tells both customers that those entries read partial rather than full, and she tries the server in each app before promising anything.